**Q: Fewer input tokens per request means a smaller Claude API bill, right? My plan is to pull our product handbook out of the prompt and let the model look things up.**

Not automatically. Loading context only on demand, called progressive disclosure, shrinks the prompt prefix, but the model may then spend extra discovery turns fetching what it used to read inline. The number to track is cost per completed task, not tokens per request.

On the workload in Anthropic's cookbook, wrapping a manual in a tool only matched the cost of the configuration with explicit prompt-cache breakpoints, and accuracy dropped. The same caution covers deferring tool schemas and similar moves. Run your eval with and without the change, and compare cost and accuracy together before you keep it.